**Structure-based chunking**

Structure-based chunking splits documents along their natural organization when preparing them for a RAG (Retrieval Augmented Generation) pipeline, such as one using Claude on Google Cloud's Vertex AI. Markdown files can be split on headers, while other formats might be split on paragraphs or other structural elements. The method works very well when document structure is guaranteed. Its major limitation is that plain text files, PDFs or user-uploaded documents might have no clear structural markers to split on.